**Q: Once I've got twelve months of sales loaded, the inventory-planner skill will start calculating seasonal multipliers, right?**

Not quite. The inventory-planner skill in Anthropic's Small Business plugin sets the bar higher than 365 days. Its seasonality reference says: "Adjust only with at least 400 days of history." The extra days beyond a full year provide enough overlap to compare the same weeks year over year. With anything under 400 days, the skill tells Claude not to compute a seasonal multiplier at all and to ask the owner instead. A shop with exactly one year of records therefore still falls on the ask-the-owner side of the threshold.